Marisol sells houses in a mid-sized town and keeps hundreds of buyers and sellers in her BoldTrail account. She would rather ask for what she needs in an ordinary sentence than click through screens between showings.

The BoldTrail plugin, listed in the Claude marketplace under the tagline "Take action with BoldTrail", is built for this. It connects Claude to her BoldTrail account so that she can work her database in plain language. She gets it with the "Add to Claude" button on the listing and signs in with her BoldTrail account. After that she can type requests such as "find my contacts with this tag" or "add a note to this contact", and Claude carries them out in BoldTrail through the plugin. An existing BoldTrail account is required.